Two teams at a freight-brokerage startup, one writing Go and one writing Java, are each about to add a settings screen for AWS keys so their services can call Claude. Neither needs it. Anthropic's Go and Java SDKs can reach Amazon Bedrock's `bedrock-runtime` endpoint through the default AWS credential provider chain, which is AWS's standard lookup for credentials.

Go passes an option from the `bedrock` package to the ordinary constructor:

```go
client := anthropic.NewClient(
	bedrock.WithLoadDefaultConfig(context.Background()),
)
```

Java plugs a Bedrock backend into the OkHttp client builder:

```java
AnthropicClient client = AnthropicOkHttpClient.builder()
    .backend(BedrockBackend.fromEnv())
    .build();
```

No key appears in either snippet. For models numbered 4.6 or lower, such as Claude Opus 4.6, both teams should pin an SDK version from before API version `2026-10-21`, since requests to those models that send it can return a 400 error.